Which comes first when you suspect someone got into an Owner's account in Claude Enterprise: reviewing the MCP tunnels or locking down the account? The account does. Reviewing certificates and tokens waits until the account is secure, and then the review covers each active tunnel. That ordering is the opening instruction of **Check each tunnel**, the verification step in the response to a compromised MCP tunnel.